**Code review: HashiCorp Vault settings for a Helm chart install**

The pull request configures a self-hosted Claude Managed Agents server, installed with the server Helm chart, to keep the secrets of vault credentials in HashiCorp Vault. The proposed `secret_store` section of the settings file:

```yaml
secret_store:
  type: hashicorp_vault
  address: https://vault.internal:8200
  prefix: cma-server/prod/
  kubernetes: { role: cma-server }
  token_file: /run/vault/token
```

**Comment 1.** The `type`, `address` and `prefix` lines are fine. Two login methods are set, though, and the section allows exactly one of `approle`, `kubernetes` and `token_file`.

**Comment 2.** `kubernetes` can't work here. It logs in with the server pod's service account token, and the chart provides no such token. The method is for a Kubernetes install of your own. The description also proposes binding the Vault role to `cma`, which is the sandboxes' namespace. Where this method applies, the role binds to the server's namespace and service account.

**Comment 3.** `token_file` expects Vault Agent beside the server, writing its token to that path, and serves other Vault login methods. This change deploys no Vault Agent. Use `approle`, which works with the chart as well as with Docker Compose and hosts.

**Requested version:**

```yaml
secret_store:
  type: hashicorp_vault
  address: https://vault.internal:8200
  prefix: cma-server/prod/
  approle:
    role_id: <role-id>
    secret_id_file: /run/cma-server/extension-files/secret-id
```

**Comment 4.** For that path to exist, create a Secret in the server's namespace with a key named `secret-id`, and name the Secret in `server.extensionFiles.secretName`. The chart mounts each of its keys under `/run/cma-server/extension-files/`.

**Comment 5.** Before the first start, run `cma-server validate-store -config /etc/cma-server/config.yaml`. On Kubernetes it runs as a Job under the server's service account.